The Railway plugin for Claude Code is CLI-first, meaning that its main way of acting on Railway is the command-line interface. It runs the `railway` CLI with JSON output, which its listing ties to reliable automation. When an operation is advanced, the plugin falls back to Railway's GraphQL API instead.